**Checking the auto mode lists after editing my settings**

*I added entries to the `autoMode` block in my Claude Code settings, then ran `claude auto-mode defaults`, and none of them showed up. Did my edit fail?*

That command can't tell you, because `claude auto-mode defaults` prints the rules built into Claude Code. To see your own settings reflected, run:

```bash
claude auto-mode config
```

This prints the four lists for the auto mode classifier, which reviews tool calls in place of routine prompts: `environment`, `allow`, `soft_deny`, and `hard_deny`. Your settings are applied where you set them, and the defaults fill in otherwise.

The format is the same for both commands. Each outputs a single JSON object containing the four lists, with every rule written as a prose string.